To keep Claude working during a minutes-long job on the Messages API, an application answers one `tool_use` block more than once. As soon as the job starts, it sends a `tool_result` block with `status: "running"`, which tells Claude that the call hasn't finished. The conversation then proceeds. After the job produces output, a further `tool_result` block for the same call carries the outcome, and Claude gives its answer. This sequence is how async tools work on supported models, Claude Sonnet 5.6 being one.